**Q: Just saved the last setting on my Linked billing OAuth app and my first tester is waiting. Can I send them to approve right now?**

Give it a few minutes first. A change that you save to the app in the Claude Console can take a few minutes to reach `auth.claude.com`, Anthropic's authorization server, which handles linking in the Linked billing beta on Claude Platform. Count the wait from your most recent change, then link the customer.

Scope edits show the delay clearly. A pushed authorization request sent in the few minutes after you change the app's scopes, before the change arrives, is refused with `invalid_scope`. If that happens, wait and send the request again.